**Six known problems in Zoom's React Native Video SDK material**

Six inconsistencies and risks, each matched with a recommended action, are recorded for developers who work with the Zoom Video SDK on React Native. They cover field naming, a flawed README example, annotation helper deprecation, unsupported share paths, drifting APIs and quickstart checks that fail on restricted networks. By its authors' account, the list came from crawled docs and reference pages together with analysis of the local package. It appears on the troubleshooting page titled "Deprecated and Contradictions" in the partner-built Zoom plugin for Claude, kept in the anthropics/knowledge-work-plugins repository.